A property management firm dusts off an old script that sorts tenant emails using Claude Haiku 3. The new maintainer hopes that swapping one model name will bring it back to life.

Claude Haiku 3 and Claude Haiku 3.5 are retired on the Claude API, Amazon Bedrock, and Claude Models on Google Cloud (Google managed). Moving Messages API code from either model to Claude Haiku 5.5 takes two passes.

First come all the changes that a Claude Haiku 4.5 migration needs. These include recounting tokens, removing `temperature`, `top_p`, and `top_k`, and ending `messages` with a user turn.

The second pass is specific to the older models. She replaces the model ID, updates the code execution and text editor tool versions if the script uses them, handles additional stop reasons, allows for trailing newlines in tool call string parameters, and reviews the prompts.